The Hevy plugin in the Claude marketplace includes three rendering tools, each with a name that starts with `render_hevy_`. They are `render_hevy_plan`, `render_hevy_routine` and `render_hevy_workouts`. Hevy itself is a mobile app for tracking gym workouts, and the plugin's tool list places these three alongside its get, create, update and search tools.